**Decision guide: choosing a Memories (Amazon Bedrock) endpoint**

The Memories (Amazon Bedrock) beta reference on the Claude platform docs offers five operations for memories in a memory store: create, list, retrieve, update and delete. All of their paths start with `/anthropic/v1/memory_stores/{memory_store_id}/memories`, where `{memory_store_id}` names the store. Two questions lead to the right call.

**Does the request target one existing memory?** If it does, append `/{memory_id}`, the identifier of that memory, to the shared prefix. If it does not, use the prefix as it stands.

**Which method matches the action?** The table pairs each goal with its method and path.

| Goal | Method | Path |
|---|---|---|
| Add a memory | POST | `/anthropic/v1/memory_stores/{memory_store_id}/memories` |
| See the memories in a store | GET | `/anthropic/v1/memory_stores/{memory_store_id}/memories` |
| Read one memory | GET | `/anthropic/v1/memory_stores/{memory_store_id}/memories/{memory_id}` |
| Change one memory | POST | `/anthropic/v1/memory_stores/{memory_store_id}/memories/{memory_id}` |
| Remove one memory | DELETE | `/anthropic/v1/memory_stores/{memory_store_id}/memories/{memory_id}` |

Counted by method, POST serves two operations (Create a Memory and Update a Memory), GET serves two (List Memories and Retrieve a Memory), and DELETE serves one (Delete a Memory). Counted by path, listing shares its URL with creation, while updating and deleting share theirs with retrieval. DELETE appears only on the path that ends in `{memory_id}`, so the deletion listed in this reference addresses one memory within one store.